**You built 16 of the 17 desktop actions**

Suppose your sandbox handles every computer use action except close-up region capture. Claude is offered the missing one anyway, because the Claude API's `computer_toolset_20260801` turns on all of its members by default. Don't let the calls arrive and fail. Remove `zoom` from what Claude is given through the toolset entry's `configs` parameter:

```json
"configs": { "zoom": { "enabled": false } }
```

Your handler still needs a fallback. Any `tool_use` block naming a withheld or unimplemented member gets its own `tool_result` with `is_error: true`.